**A background session in Claude Code sits on `opening… · esc to cancel` forever, and `claude attach` just hangs with no error. We pin an older version. Known problem?**

On versions before v2.1.247, those symptoms match a dead terminal host process, the process that a background session's terminal runs in. A dead host could pass every liveness check the background service ran. Opening the session therefore showed `opening… · esc to cancel` indefinitely, and `claude attach <id>` waited without reporting an error.

Current versions report the failure. On Linux and WSL the row in agent view shows `terminal host process died — press Enter to restart`, and `claude attach <id>` either restarts the session or prints the cause and exits.